**Q: From what I can tell, clip work in the Restream plugin for Claude is organized around "projects." Do I have that right, and what are the tool names?**

That matches the tool names. Three of the four clip tools in the Restream plugin for Claude refer to a clips project: create_user_clips_project, get_user_clips_project_details and list_user_clips_projects. Going by their names, they create a project, fetch one project's details and list a user's projects. The fourth, create_user_clip_download, concerns downloading a clip. Together they line up with what Restream's Claude marketplace listing promises: making shareable clips from event recordings, stored videos or public video URLs, browsing them and downloading them.